**When the chessboard comes back with pieces misplaced**

Lucía's chess club app turns a photo of a board into a written position. Claude Sonnet 5.6, called through the Claude API, sometimes confuses bishops with pawns, and her workaround is to resend the same photo and hope.

A wrong image interpretation calls for three steps in order:

1. Check the picture. It should be clear, high in quality, and the right way up, so Lucía fixes dim or rotated shots first.
2. Apply prompt engineering, which means improving the wording and structure of the request. She states which side White plays from and puts the image before her text, the order that works best with Claude.
3. If the errors continue, report them by flagging the output with thumbs up or down in claude.ai, or by contacting the support team at https://support.claude.com/.